**Lab exercise: get a generated presentation onto disk with the Anthropic Go SDK**

**Goal.** Ask `claude-opus-5-6` on the Claude Messages API for a three-slide deck about a team offsite, then save the files the run produces.

**Part 1: set up the request.** Which two pieces must sit beside the prompt?

*Answer:* the skill and a code execution tool, because Agent Skills need one. Both are non-beta fields for `client.Messages.New`.

```go
Container: anthropic.MessageCreateParamsContainerUnion{
    OfContainers: &anthropic.ContainerParams{Skills: []anthropic.SkillParams{
        {Type: anthropic.SkillParamsTypeAnthropic, SkillID: "pptx", Version: anthropic.String("latest")},
    }},
},
Tools: []anthropic.ToolUnionParam{
    {OfCodeExecutionTool20260521: &anthropic.CodeExecutionTool20260521Param{}},
},
```

**Part 2: find the files.** How does a skill report what it wrote?

*Answer:* exactly as other code execution does. For a `BashCodeExecutionToolResultBlock` `b`, confirm that `b.Content.Type` equals `"bash_code_execution_result"`, since any other type is an error reported in `b.Content.ErrorCode`. Then range over `b.Content.Content` and keep each `output.FileID`. A `CodeExecutionToolResultBlock` lists its files in the same field, so gather IDs from both block types.

**Part 3: download.** What does `client.Files.Download` return, and what must you close?

*Answer:* it returns an `*http.Response`. Copy its `Body` to the destination, then close both the body and the local file.

```go
func save(ctx context.Context, id string) error {
    file, err := client.Files.Download(ctx, id, anthropic.FileDownloadParams{})
    if err != nil {
        return err
    }
    defer file.Body.Close()
    out, err := os.Create(id)
    if err != nil {
        return err
    }
    if _, err := io.Copy(out, file.Body); err != nil {
        out.Close()
        return err
    }
    return out.Close()
}
```

This version uses the file ID as the local filename.